**Role prompting through the system prompt**

Role prompting gives Claude a specific role in the system prompt, such as CFO for a financial analysis. According to the evaluation answers in the Claude Cookbook guide "Retrieval augmented generation" (July 2, 2024), the result is analysis that is more detailed, insightful, structured and actionable than analysis produced with no specific role. The statement dates from the Claude 3 era: the recorded run used Claude 3 Haiku for generation and Claude 3.5 Sonnet as judge.